Zero data retention (ZDR) does not cover vaults, the beta credential-storage feature of Claude Managed Agents. Their status is not eligible, with one exception: self-hosted Managed Agents under Legacy ZDR. Managed Agents sessions, which reference vaults at creation, are stateful resources, and a session's transcript persists until you delete it.